**Q: We run Claude Code through Google Cloud's Agent Platform, so I assumed our prompts never reach Anthropic. Is that right for the default Opus model?**

Not necessarily. The default Opus model for Claude Code on Google Cloud's Agent Platform (formerly Vertex AI) is Claude Opus 5.6, and it is classed as a Covered Model. For that model you are required to share prompts and responses with Anthropic, and whatever is shared is kept for a minimum of 30 days. The one exception is a project that Anthropic or Google has confirmed can use Claude Opus 5.6 with zero data retention. Without that confirmation, Agent Platform rejects requests to Opus 5.6 until data sharing is turned on.